**JSON schema in `output_config.format`: the preferred format for judge replies**

A JSON schema passed in `output_config.format` turns on structured outputs in the Claude API. In an eval where a second Claude call acts as the judge (the model that grades the app's output), this is preferred over a prompt line such as "respond with only JSON". The prose request yields free-text JSON, which fails on unescaped quotes in the judge's explanation often enough to matter. The schema's guarantee has a condition: parsing is deterministic when the response's `stop_reason` is `end_turn`.